The Advanced Compute add-on is a New Relic add-on that the New Relic connector for Claude requires for its AI analysis tools. The connector's Claude marketplace listing gives it as one of the items to have in place before connecting, and ties it specifically to those tools. It is listed separately from the other prerequisites: a New Relic account, MCP access enabled in the feature control manager, and a role with MCP read permission.